The Organization Admin is one of three roles needed for the Enterprise Frontier Safeguards (EFS) beta on Claude Platform. Working in the Claude Console, this person connects the bucket, turns EFS on for each workspace, and attaches any key. The second role, a cloud admin, runs a setup file from the Claude Console that creates the bucket and a key and gives Anthropic access, on Amazon S3 or Google Cloud Storage. The third role is the organization's reviewers, who review Safety Cases once setup is done.